Before planning an agent that launches programs of many agents, check where the feature is offered. It is in beta on Claude Models on Google Cloud (Anthropic managed), in beta on Claude Platform on AWS, and in beta on the Claude API. These executions, called workflow runs, belong to Claude Managed Agents, whose beta header carries a date in its name: `managed-agents-2026-04-01`.